Anthropic's internal version of a Claude Tag-like system authored more than 50% of all code submitted for pull requests at the company as of July 2026. Claude Tag is Anthropic's shared workspace agent, which teams tag into workspaces like Slack. Deputy CISO Jason Clinton gives the primary reasons Anthropic can run the internal system safely: all of the work happens in ephemeral VMs separated from production keys and accounts, with a human review before anything lands.